Whether the data sits on disk or in a variable, a Ruby upload to the Claude Files API can use the same wrapper. A file on disk is named with a `Pathname`, while in-memory content is passed directly. Both go inside `Anthropic::FilePart`, which is then handed to `client.files.upload` as `file:` in the Anthropic Ruby SDK, version 1.64.0 or later.

```ruby
require "pathname"

from_disk = client.files.upload(
  file: Anthropic::FilePart.new(Pathname("budget.pdf"), content_type: "application/pdf")
)

from_memory = client.files.upload(
  file: Anthropic::FilePart.new("Agenda for Monday", filename: "agenda.txt", content_type: "text/plain")
)
```